**Timeline: who gets involved, and when, before a modernization run**

Anthropic's forward deployed engineers describe a six-step process in "How to prepare for AI-driven code modernization projects" (September 23, 2026). People enter it early.

**Often during Steps 1 through 3.** As soon as requirements are identified, conversations open with outside teams: platform or infrastructure for the host, QA or release engineering for test capacity, security and compliance for approvals. Each often has its own backlog or approval process.

**Step 2, the certificate.** The conditions every change must meet are written with those who will review and promote changes. Developers, user groups, and business leads who depend on the codebase join while design is still open, which shapes what is measured and earns their buy-in at review.

**Step 3, the promotion policy.** A tiered review path is written down and agreed in advance with reviewers, fitted to existing change management where possible. It sets review depth per change, since agents outpace diff-by-diff human review and the project must finish on an acceptable timeline.

**Step 4, prerequisites.** Codebase work includes a dependency map grounded in build and compile logs, import analysis, or runtime traces. The code modernization plugin's `map` command is a good start, but codebase size and age may demand more. Also needed are a plan for dependencies or packages, a CI/CD compatibility check if required, a code-freeze policy when modernizing in place, and a communication plan for active developers.

**Before the full run.** Feedback from subject matter experts tunes the certificate and workflow, and their sign-off on samples further justifies lighter review where confidence is high. This front-loading reverses the traditional, non-agentic pattern of reviewing at the end.